**`POST /v1/messages/count_tokens`**

`POST /v1/messages/count_tokens` is the token-counting endpoint in the beta Messages API reference of the Claude platform. The reference titles it "Count tokens in a Message" and describes its job as counting the number of tokens in a Message.

```
POST /v1/messages/count_tokens
```

It is separate from `POST /v1/messages`, the endpoint that has the model generate the next message in a conversation.